Kenji coaches junior advisors, and one of them brings him a client's question: how much might this portfolio grow, how was that figure reached, and what happens with the advisory fee in the calculation?

The `wealth-projections` skill in the BlackRock Advisor Center plugin for Claude addresses all three parts. It explains modeled performance, projected wealth, the methodology, and advisory-fee treatment. It also explains unsupported performance or projection requests, meaning the cases where someone asks for something that isn't supported. The skill is used when asked to show modeled performance or to project wealth. Kenji can have the junior advisor ask for a wealth projection, then raise the method and fee questions, since those topics fall under the same skill.